In the conversation history, a Skill's instructions show up as command output, positioned after the user's message. With a model that supports Agent Skills, for example `claude-opus-4-8`, each file Claude loads costs one round: a `cat` command, then a tool result carrying the contents in `stdout`. Loading both `/mnt/skills/pdf/SKILL.md` and the `forms.md` it points to therefore takes two separate Bash calls.